Beatriz builds storefronts for small retailers and has two complaints. She repeats the same project conventions to Claude Code in session after session, and she checks every change by hand because Claude has no way to confirm its own work.

Claude Code addresses these with two groups of tools. For memory, the key ones are the `CLAUDE.md` file, the `/memory` and `/dream` commands, and mentioning `@claude` in pull requests. For verification, which means giving Claude a way to check its own output, the key ones are the Chrome extension, `/simplify` and the Desktop app. `/simplify` is a bundled skill that ships with the CLI. If Beatriz has time for only one change, the Claude Code team names verification as the single most impactful practice. She can run `/help` to see which commands her session offers.